A skeptical lead at a firm making warehouse scanner software objects to choosing Claude models from benchmark numbers. The tasks are public, she says, so the models may have memorized them, while her codebase is private.

Anthropic checked for this on SWE-bench Pro, the public software engineering benchmark behind many of its Claude Platform cost comparisons. A model judge found strong signs of recall, meaning task content reproduced from training, on some problems. Anthropic recounted its caching, model, effort, upgrade and re-run comparisons without those problems. Every comparison kept its direction and every tie stayed a tie. Score gaps moved by less than 2 points, and no cost ratio changed by more than 11% of its value.

Her concern isn't fully settled: models might have seen the unflagged problems too, so the recount doesn't rule out a recall effect. She should treat the comparisons as a guide and confirm them on her own tasks.